A procurement specialist's company already has a commitment with Anthropic. The operations team now wants a work management platform with AI agents, and she asks whether that existing commitment can go toward it.

For Asana, it can. Asana, an agentic work management platform powered by Claude, is available to buy through the Claude Marketplace. Its listing says that an organization with an existing Anthropic commitment can apply that commitment to the purchase. This depends on the organization already having such a commitment, which hers does.

To begin, she can use the "Request to buy" option on Asana's Claude Marketplace listing. The listing also directs buyers to contact the team to find the right path for their organization.